**Q: My understanding is that a Claude Code plugin is just a bundle of slash commands. Is that all it holds?**

No, slash commands are only one of four things it can hold. Anthropic's October 9, 2025 announcement describes a Claude Code plugin as a lightweight way to package and share any combination of these:

- **Slash commands:** custom shortcuts for frequently used operations.
- **Subagents:** purpose-built agents for specialized development tasks.
- **MCP servers:** connections to tools and data sources through the Model Context Protocol.
- **Hooks:** customizations of Claude Code's behavior at key points in its workflow.

Since any combination is allowed, a plugin might contain only slash commands, or it might pair a subagent with a hook.